**Question:** I'm building an aggregator for the Anthropic C# SDK, something that collects streamed events. I assume I should track each block's state by the event's index and not keep one running buffer. Correct? And is there anything to watch for with usage numbers?

**Answer:** Correct. The SDK's contributor guide (CLAUDE.md in anthropics/anthropic-sdk-csharp) says per-block state is keyed and flushed by the event's `Index`, not by "everything accumulated so far".

On usage, the cumulative usage fields on the `message_delta` event are nullable. When one of them is null, it shouldn't overwrite the value that came earlier from `message_start`.